A citation checker for academic editors looks up dozens of references per manuscript with Claude Sonnet 5.5. Worried that the journal's formatting rule would fade over a long run, its developer made the harness repeat the rule after every single lookup. The model sometimes skips the rule regardless.

The repetition can be the cause. Claude Sonnet 5.5 may ignore the developer's own instructions and reminders when they come after every tool result, so on this model a harness should not attach a reminder to each one.

The developer removes the per-lookup repetition. When a reminder is sent, it travels as a separate mid-conversation system message placed after the `user` message that carries the tool results, and it is never merged into a block that holds the editor's own words.